Months ago, a computational chemist added a database's address to his list of permitted websites so that his scripts could reach it. Now he has saved an API key for the same site for a Claude Science plugin, and Claude isn't using it.

The earlier entry is the obstacle. If a site is in the allowed websites in **Settings > Capabilities**, he needs to remove it there so that Claude can use the saved key. On Team and Enterprise plans, he asks an Owner to remove it. The change has a side effect: code outside his plugins may then lose access to the site, so his older scripts could stop reaching it. Once the site is removed, Claude uses the key for code that runs in the cloud, in his own chats that aren't shared.